Every time Keiko writes a spec with Claude Cowork, she first copies material out of her team's other tools and pastes it into the chat by hand. As a product operations lead she finds this slow, yet she also wants to decide what Cowork is allowed to reach.

Connectors are the Claude Cowork feature for this. A connector links Cowork to one of the user's systems so that it can work with that system directly, which makes Cowork more powerful. The user controls permissions and access, so Keiko stays in charge of what Cowork can get to. To set connectors up, she navigates to Customize → Connectors in Cowork. She can do this as part of her setup before asking for a PRD (product requirements document), alongside choosing the folder of files that Cowork will read from.